**`end_turn` and other `stop_reason` values**

`stop_reason` is the field of an Anthropic Messages API response that says why Claude stopped. The client in the "Build an MCP client" tutorial (Model Context Protocol docs, 2026-07-28) gives special handling to three values: `tool_use`, `max_tokens` and `refusal`. Every other value, most often `end_turn`, is taken to mean that the reply is complete. The field is worth checking because a client that ignores it could present a refused or cut-off reply as though it were an empty answer.